A marketing analytics vendor serves Claude to agencies through Amazon Bedrock. To avoid per-customer configuration, an administrator switched on customer-controlled storage across the entire AWS account. Some requests now fail with a 400 error.

This matches a known effect in Enterprise Frontier Safeguards (EFS), which keeps retained prompts and responses in storage that the customer controls. Turning EFS on for a whole account or AWS Organization can make requests that don't name a linked project fail with a 400. A linked project is a Bedrock project tied to a user profile that identifies one end customer, here one agency. The broad setting also defeats isolation between customers.

EFS belongs only on the projects of eligible end customers. Each needs its own project, and the vendor attests to eligibility separately for each. The account-level setting is turned off like this:

```bash
aws bedrock put-trusted-access-program-account-enrollment \
  --program-identifier anthropic-efs \
  --opt-in disabled \
  --region us-east-1
```